Ingrid's staging deployment job worked on a test runner. On the company's centrally administered runners, the tools she listed on the command line are refused, and she suspects her hook and deployment servers aren't being honored either.

Those runners carry Claude Code managed settings, and three of them change where a deployment job's pieces must be defined:

- With `allowManagedHooksOnly`, the deployment hook has to be defined in the managed settings.
- With `allowManagedMcpServersOnly`, the deployment MCP servers have to be on the managed allowlist.
- With `allowManagedPermissionRulesOnly`, Claude Code ignores `--allowedTools`, so the tools the job needs have to be allowed in the managed settings.

The third one explains her refused tools. Ingrid asks the administrator which of these settings the runner carries, then has tools such as `mcp__deploy-staging__release` allowed in the managed settings, along with the hook and servers where required.